**Subagents in Claude Code use the same editing tools as Claude, so I assume `/rewind` rolls back their work too?**

Usually not. A subagent does make its edits with Claude's file editing tools, but Claude Code usually doesn't capture those edits in your session's checkpoints, the restore points that `/rewind` returns to.

How the subagent runs decides the result. A skill with `context: fork` that runs in the foreground edits your working tree during your own turn, and rewinding restores its edits as usual. With any other subagent, rewinding restores only the files Claude had already edited in your conversation. The subagent's edits to other files remain, and you revert them with version control, such as Git.